# Briefing: Authoring Content for incident.io Investigations from Claude

**Subject.** The incident.io plugin, found in the Claude plugin marketplace on claude.com, is described as making an agent fluent in incident.io. Part of its scope is live operational work: incident response, investigation, on-call schedules and escalations. The other part, and the focus of this briefing, is authoring the operational content that incident.io investigations draw on. That content consists of runbooks, skills, plugins and architecture docs.

**Architecture docs.** An architecture doc states what each system is, where it runs, what it depends on, and what things are really called. Examples of those real names are cloud projects, clusters, namespaces and hostnames. Writing and maintaining these documents is the job of the plugin's `architecture-author` skill.

**Extensions.** An organisation gives incident.io's agents its own knowledge and tools through extensions. The term covers plugins of skills, and it covers connectors such as MCP servers and HTTP APIs. The plugin's `extensions` skill is there to set up, explain and troubleshoot them.

**Two meanings of "plugin."** The incident.io plugin is something added to Claude from the marketplace. The plugins among incident.io extensions are collections of skills for incident.io's own agents. The first helps author and set up the second: plugins and skills are among the content it authors, and its `extensions` skill deals with their setup.